An operations lead at a wealth firm is asked whether the firm's systems can feed an automated summary of clients' private investments, and which numbers would come from where. For the alts-brief skill in Anthropic's Claude for Financial Advisors plugin, the answer splits in two. The alternative-investments ("alts") book comes from the alts platforms iCapital, Addepar and CAIS. From them the skill pulls positions, NAV vs. commitment, called and unfunded amounts, contributions, distributions, subscriptions, redemptions and lockups, along with the platform's own IRR, TVPI, DPI and RVPI figures. The liquid book and the IPS (investment policy statement) target come from the portfolio platform, which is Orion Connect, Addepar or Envestnet. The brief sets the two side by side. Addepar appears in both lists, so a firm that uses it has a platform on each side.